# Approver's notes: an IAM request for Safety Cases on Claude Platform on AWS

*Request:* "Please attach the Safety Case IAM actions to the role that all of our developers share. We only want to look at one workspace."

*Context:* The Safety Cases API is in beta and is part of the Compliance API. It gives an organization's tools access to the Safety Cases that Anthropic sends for investigation and response.

**Declined as written; approved for one dedicated principal.** The reasons and conditions follow.

- The IAM actions for Safety Cases cover every workspace, so granting them to a shared role reaches far beyond the one workspace named in the request. The same caution holds elsewhere. On Claude Models on Google Cloud (Anthropic managed), the Safety Case permissions also cover every workspace. On Claude Platform, each Console Admin API key created while the API is available gets access, which is why creators and holders of those keys are restricted and unneeded keys are deleted.
- The request is incomplete. The principal also needs the two AWS STS actions required of every caller.
- The Compliance API has to be on first. That prerequisite is common to all three platforms. Only the credential differs afterward: IAM actions with AWS credentials here, IAM permissions with Google Cloud credentials on Google Cloud, and a Console Admin API key on Claude Platform.
- The tool authenticates with AWS credentials and can leave out the `anthropic-workspace-id` header. It must send `anthropic-version` on each request.

**Acceptance test.** List Safety Cases as the new principal. A 200 status closes this ticket, whether the list has entries or is empty, because either result shows that the principal can list them.